Before a freelancer registers a dog-walking marketplace so owners can log in with Claude accounts, she wants every answer ready. Signing in with Claude is in beta, and its app is created by clicking **Create** on the Claude Console's OAuth apps page. The form asks for four values:

- **App name:** what users see when they approve a sign-in, so the marketplace's public name fits better than an internal code name.
- **What the app can do:** only **Sign in with Claude for individuals**.
- **Authentication mode:** the client type, confidential or public.
- **Redirect URI:** the address the browser returns to after sign-in.

A checkbox then accepts the Linked Identity Terms, the terms for signing in with Claude. Selecting it accepts them on behalf of the organization, and creating the app requires the Admin role there.